**Does Anthropic need my CA's private key uploaded for the MCP tunnel to work? I figured I'd hand over both files and wipe my laptop copy.**

The file you register in the Claude Console is the CA certificate, `data/ca.crt`. The private key, `data/ca.key`, is yours to hold, and wiping it would hurt later. With manual provisioning of MCP tunnels on Claude Platform (research preview), Anthropic's Helm chart deploys no cert-renew CronJob, so you renew the server certificate yourself, and signing a fresh one requires that CA key. Move `data/ca.key` somewhere both durable and secure, where you can still reach it at renewal time.